Before quoting a bank's automation numbers in an article, a financial journalist wanted to know exactly what they covered. The figures came from Anthropic's customer story about N26, the fully licensed digital bank. One year after implementing Claude, N26 had automated up to 70% of tasks across targeted processes, with ongoing improvements continuing to push the number higher. It had also reduced manual processing by up to 50% across specific processes. Both numbers carry limits that the journalist kept in her copy. Each is an upper bound, stated as "up to", and each applies to chosen processes, not to all of the bank's work. The 70% figure also matches the goal N26 had set for automation in targeted areas after beginning with Claude in 2024.